**Interview question: a Claude research stream dies halfway. What do you salvage?**

*Prompt for the candidate:* a service streams Claude Messages API responses with the web search tool enabled. The connection drops. Explain what can be kept and how to finish.

*A strong answer starts with the model version.* On Claude 4.5 models and earlier, a stream cut off by a network issue, a timeout or another error can resume from where it stopped, so the entire response is not processed again. The service saves what arrived, sends a new request whose new assistant message begins with that partial response, and streams the remainder. Claude 4.6 and later models use a different second step: the partial response goes into a user message along with an instruction to continue.

*It then asks how far the stream got.*

- Only `message_start` arrived. That event has the `assistant` role, the `model`, an empty `content` array and `null` for `stop_reason` and `stop_sequence`, so there is no content to keep. Its `usage` is an early figure too: Anthropic's example shows 2679 input and 3 output tokens there, against 10682 and 510 in the later `message_delta`.
- The drop came during the search call. The `server_tool_use` block begins with `"input":{}` and spells its query through `partial_json` strings in `input_json_delta` events. A buffer holding `{"query` is not complete JSON; the example needs every fragment to reach `{"query": "weather NYC today"}`. Tool use and thinking blocks cannot be partially recovered, so streaming resumes from the most recent text block.
- The drop came during answer text. The text received so far is the partial response.

*It names the exceptions.* With structured outputs or strict tools, the partial output is discarded and the request is sent again. On requests that enable Resumable Messages (beta), a stream that fails after sending a resumption token is retried with the same token.